The dcf-model skill in Anthropic's financial-services repository sets how negatives and zeros look in its Excel discounted cash flow (DCF) models. Negative numbers appear in parentheses with the format `(#,##0)` and not with a minus sign. Zeros are displayed as "-", and the skill has Claude achieve this through number formatting, for example:

```
$#,##0;($#,##0);-
```